**New to the Claude Agent SDK. When someone clicks an old chat in my app, do I have to start the agent again just to show what was said?**

You don't. `get_session_messages()` in the Python Claude Agent SDK (v0.1.51 or later) loads a stored conversation from its transcript on disk without spawning the agent. It returns the user and assistant turns in order, ready for display:

```python
from claude_agent_sdk import get_session_messages

messages = get_session_messages(session_id, directory=DEMO_DIR)
for m in messages:
    print(m.type, m.uuid)
```

Pass the clicked session's ID and your project directory (`DEMO_DIR` here). Each item is a `SessionMessage` with a `type` (`"user"` or `"assistant"`), a `uuid`, and a `message` dict shaped like the Anthropic Messages API (`role`, `content`).